A data engineer at a logistics firm, Tomasz, has been asked to design a warehouse table for his developers' daily coding-assistant activity, and he wants the column list settled first. The Claude API's Claude Code Usage Report (`GET /v1/organizations/usage_report/claude_code`, returning `BetaClaudeCodeUsageReport`) supplies that data, and every record in its `data` array carries the same fields.

`actor` is the user or API key. `core_metrics` holds commits, lines of code, sessions and pull requests. `customer_type` is `"api"` or `"subscription"`. `date` is the UTC day covered, and `is_remote` marks remote sessions such as Claude Code on the web, which are reported as separate rows from local usage. `model_breakdown` gives tokens and cost per model. The remaining fields are `organization_id`, `terminal_type` and `tool_actions`.

The tenth field, `subscription_type`, is optional. It is `"enterprise"` or `"team"` for subscription customers and `null` for API customers, so Tomasz makes that column nullable.